**The migration log keeps printing the same lock line**

Repetition of `the database ended a migration's wait for {lock}` or `a migration still waits for {lock}` during a Helm upgrade of self-hosted Claude Managed Agents means that some other transaction stands in the migration's way. The first choice is patience, because a terminated transaction loses whatever it hasn't committed. If waiting isn't possible, identify the blocker by the `pid` in the log line, or through `pg_blocking_pids(pid)` on the waiting migration's `pg_stat_activity` row when the line omits it. Pass that value to `SELECT pg_terminate_backend(<pid>);`. Hold the next `helm upgrade` until the migration Job either finishes or fails.